A game studio is building an agent on Claude Managed Agents that runs build scripts and test commands. The studio already operates its own build machines and would like the agent's tool calls to execute on infrastructure that it hosts.

Self-hosted sandboxes are the matching feature. Available for Claude Managed Agents since May 19, 2026, they are an alternative to running tool execution in Anthropic's infrastructure. The studio can keep building on Claude Managed Agents and host the sandbox where the agent's tools execute.

If the studio reaches Claude through AWS, the option exists there too: self-hosted sandboxes became available on Claude Platform on AWS on May 29, 2026. The choice in front of the team is where tools run, either in Anthropic's infrastructure or in a self-hosted sandbox.